**The session is claimed, but where do the tools come from?**

A climbing-gym chain already has code that claims each route-planning session from its queue. The developer now needs something to execute the agent's tool calls for that single session and is unsure how to tell it which tools exist.

The session tool runner in Claude Managed Agents (beta) does this job for self-hosted environments, given a session ID and a tool list. It is `client.beta.sessions.events.tool_runner()` in Python, `client.beta.sessions.events.toolRunner()` in TypeScript and `client.Beta.Sessions.Events.NewToolRunner()` in Go. The list goes in `tools` (Go: `Tools`).

Building the list takes two steps. First, set up an `AgentToolContext`, which defines the working directory and path policy. Then pass it to `beta_agent_toolset_20260401(env)` (TypeScript: `betaAgentToolset20260401(ctx)`; Go: `agenttoolset.BetaAgentToolset20260401(env)`), which returns `bash`, `read`, `write`, `edit`, `glob` and `grep`.